**What to have ready before generating a file with Claude**

Suppose you want Claude to generate a PowerPoint presentation through the Claude API. You should already know the basics of making API requests. For tooling, either install the client SDK for your language or work from the shell with `curl` and `jq`. Register for a Claude Console account at platform.claude.com if you lack one, then pick an authentication method. With those pieces in place, you have met the prerequisites for getting started with Agent Skills.